Asking the Claude API for a summary of Claude's thinking takes one extra key, and where that key goes matters. It isn't passed alongside `model` or `max_tokens`. It belongs inside the `thinking` dictionary, beside `type`. In the Anthropic Python SDK, a streaming request for adaptive thinking with a summary passes this argument:

```python
thinking={"type": "adaptive", "display": "summarized"}
```

The value `"adaptive"` selects the type of thinking, and the key that requests the summary is `display`, set to `"summarized"`.